The circuit breaker in `grow`, the openshell-policy component that decides Claude Managed Agents sessions' proposals for network access, calls the same code as `agentpolicy stop`. It stops a session that keeps asking for access it is refused, counted against `max_rejections` since the session was last resumed, or one that asks for something the Claude reviewer calls suspicious (rejected or escalated). OpenShell's own drafts are excluded: a denied connection is not a request, and a page the agent fetched could cause any number of them. Since `grow` checks for a stop before every decision, a stop landing mid-pass takes effect at once.